Letting the server compact the context of a tool-using Claude agent takes two settings: a `compact_20260112` edit placed in `context_management`, and the beta `compact-2026-01-12`. This is server-side compaction. An agent can use it while the SDK manages the tool-calling loop, and the same is true of streaming, because the tool runner (itself a beta in the Claude SDKs) supports both capabilities.